Monday mornings are when a car-rental chatbot's reviewers all sign in and open flagged conversations together. The team's internal tool, which runs against Claude Models on Google Cloud (Anthropic managed), treats any failure as permanent and marks those items as broken. The logs show a mix of 429 and 503 responses.

Both status codes from the Safety Cases API call for the same response, which is to retry the request later. The tool should put those items back in its queue for another attempt instead of discarding them.

A second rule applies on Claude Models on Google Cloud (Anthropic managed) and on Claude Platform on AWS. Message reads, meaning requests to read a flagged message, have a rate limit, and the team has to keep its reads within it. Pacing the Monday burst through the queue is one way to do that.